# The shape of a well-organized custom skill for Claude

A custom skill teaches Claude an organization's workflows and domain knowledge. On disk it is a folder, and the Claude Cookbook recommends one folder per skill, with a name that makes its single purpose obvious. This follows from the principle of single responsibility: a skill covers one area of expertise. Financial analysis belongs in one skill and brand standards in another. When a task spans both, the two skills are combined, which avoids the duplication that comes with packing everything into one mega-skill.

```
custom_skills/
├── financial_analyzer/
│   ├── SKILL.md
│   ├── scripts/
│   └── tests/
├── brand_guidelines/
│   ├── SKILL.md
│   ├── REFERENCE.md
│   └── assets/
```

Both folders contain `SKILL.md`, the skill's main document. It should be comprehensive yet concise, and the recommended structure holds it under 5,000 tokens. The remaining pieces appear only where a skill needs them:

- `scripts/` holds modular Python or JS files.
- `tests/` holds unit tests for those scripts.
- `REFERENCE.md` carries additional documentation.
- `assets/` stores items such as logos and templates.

The example shows how the choice varies. The financial analyzer has code and therefore tests, while the brand guidelines skill has extra documentation and assets instead.

`SKILL.md` also has frontmatter, the metadata that includes the skill's `name` and `description`. Keeping it minimal makes skill discovery faster. The sizes the Cookbook gives are 64 characters for `name` and 1024 characters for `description`.